**`argocd.argoproj.io/hook-finalizer` during MCP tunnel cleanup**

`argocd.argoproj.io/hook-finalizer` is the finalizer to remove when an object stays in place while you clear a failed Argo CD sync of a Claude Enterprise MCP tunnel. The cleanup deletes the setup Job and the other objects named `mcp-tunnel-setup`. For any object that remains, take the finalizer off, for example with `kubectl edit`. Then start a new sync. Should that sync fail immediately and show the first sync's message, run one more sync.